**Q: Our collector stores Claude Desktop logs in S3, so there's no `/var/log/claude-otlp` to search. Does that rule out the content-capture test?**

No, you search a downloaded copy instead. On the Claude Desktop on third-party (3P) device, send `Run this command: echo laptop1-capture-check` in a new task or Code session, using a new name in place of `laptop1` for each check. Create an empty folder and download into it the files written to the bucket since you sent the prompt. Then point the search at that folder:

```bash
grep -rohE '(prompt|tool_input)"[^}]*laptop1-capture-check' \
  <your-folder> | sort -u
```

The results show whether the device sends typed prompts and tool inputs. Delete the folder when you finish.